You created a GKE Standard cluster with default options, installed Anthropic's `cma-sandboxes` Helm chart without errors, and now hostname lookups fail inside your Claude Managed Agents (beta) sandboxes. Such clusters run kube-dns with NodeLocal DNSCache, and the chart has to be told. Get the cluster IP of the `kube-dns-upstream` service:

```bash
kubectl -n kube-system get svc kube-dns-upstream -o jsonpath='{.spec.clusterIP}'
```

That output replaces `<address>` in the setting the values file was missing, `gke: {dns: nodeLocalCache, kubeDnsUpstreamIP: <address>}`.